**How the `ant` worker proves access to its queue**

A worker for a Claude Managed Agents self-hosted sandbox (beta, Claude API) needs to know which queue to serve and needs a credential for it. The `ant` worker takes both from variables set on its host:

```bash
export ANTHROPIC_ENVIRONMENT_ID="env_..."
export ANTHROPIC_ENVIRONMENT_KEY="sk-ant-oat01-..."
```

Creating the environment by API call still leaves a manual step, since the `sk-ant-oat01-...` value comes only from the **Generate environment key** button on the environment in the Claude Console. That value is the environment key.